Replacing the signing secret for a Claude Enterprise organization's Inference hooks offers no overlap window to plan around: Anthropic never signs a request to the AI security server with both the old and new secrets. The switch happens at once, the replacement is revealed only once, and the previous value becomes unretrievable. The control sits under **Request signing** and is named **Rotate secret**, or **Generate secret** when it is creating the organization's first secret.